**How do I stop Claude from writing math with backslashes and dollar signs?**

*My tutoring app shows plain text, and Claude's equations arrive full of things like `\frac{}{}` and `$`. What is that, and can I turn it off?*

That notation is LaTeX, a markup language for typesetting math. Claude's latest models (current models include Claude 4.6 and later and Claude Haiku 4.5) default to it for mathematical expressions, equations and technical explanations. To get plain text, add these instructions to your prompt:

```text
Format your response in plain text only. Do not use LaTeX, MathJax, or any markup
notation such as \( \), $, or \frac{}{}. Write all math expressions using standard text
characters (e.g., "/" for division, "*" for multiplication, and "^" for exponents).
```

The prompt names the markup to avoid and supplies ordinary characters for division, multiplication and exponents.